A data analyst at a small publisher wants to call Claude from a Python script and is unsure which package is the official one and whether her older interpreter will do. The package is `anthropic` on PyPI, the official Python SDK for the Claude API, and its code lives in the anthropic-sdk-python repository on GitHub. She installs it like this:

```sh
pip install anthropic
```

Her interpreter matters because the SDK's v1 line needs Python 3.10 or later. That minimum is set by the `requires-python` field in the repository's `pyproject.toml`, so an interpreter older than 3.10 has to be replaced before she can use v1. The v1 line is built on the `httpx2` library.